# Memo to a new teammate: caching when you don't control the tool list

Welcome aboard. Our agent runs on the Claude API with prompt caching, where a `cache_control` marker sets the breakpoint up to which a request prefix is cached. With ordinary tools the rule is simple: mark the last one in `tools`, and everything from the first definition to that marker is cached. Two situations are less obvious, because the final shape of the tool list isn't fully in our hands.

**Toolsets expand into members.** An `mcp_toolset` entry stands for several tools, and we have no say over their order. We can't pick a "last" member, so we put `cache_control` on the `mcp_toolset` entry and the API applies it to the final expanded tool. Computer use and browser use toolsets work alike: the marker belongs on the toolset entry, and the breakpoint falls after the toolset's definition.

**The model discovers tools as it goes.** Our rarely used tools are marked with `defer_loading`. Deferred tools are left out of the system-prompt prefix. When the model finds one through tool search, the definition arrives as a `tool_reference` block appended to the conversation history. Nothing in the prefix moves, so our small always-loaded set keeps hitting the cache turn after turn, however many tools are discovered.

You may wonder whether discovery disturbs strict mode, which builds a grammar from the tools. On Claude 5.5 and earlier models it doesn't. Grammar construction ignores which tools are deferred and uses the full list, so grammar caching survives dynamic loading. That statement is specific to Claude 5.5 and earlier models, so keep the condition attached when you repeat it.